Players of a mobile trivia game see a toast message whenever question generation fails, and the developer built it by passing the API's error text to the screen and matching a few known phrases to friendlier wording. In a test of `claude-sonnet-4-6` through the OpenAI Python SDK, errors still parse, yet none of the phrases match.

Anthropic's OpenAI SDK compatibility layer, which lets the OpenAI SDK call the Claude API, keeps error formats consistent with the OpenAI API. That is why the parsing works. The detailed messages inside those errors are not equivalent to OpenAI's, so a phrase table written for OpenAI's wording cannot be trusted.

The error messages should be used only for logging and debugging. In this game, the text belongs in the server log, where a developer can read it, while players get wording that the app defines itself without matching on the message.